**The two halves of an agent identity key**

Agent identity in self-hosted Claude Managed Agents rests on one key pair. The private half stays with your server, which uses it to sign a short-lived JSON Web Token (JWT) that names an agent and accompanies that agent's MCP calls. The public half is published for the receiver, meaning the MCP server or gateway that takes the call. Once the receiver has checked the signature, it can grant access agent by agent. It has to be set up to accept the tokens before the agent begins sending them, or the agent's calls can fail.

*The private half.* It is an RSA key of 2048 bits, created at the top of the extracted archive:

```bash
mkdir -m 700 agent-identity
openssl genpkey -algorithm RSA -pkeyopt rsa_keygen_bits:2048 -out agent-identity/signing-key.pem
```

Two settings avoid a key file altogether: `key_secret` uses your secret manager, and `kms_key` uses AWS KMS or Google Cloud KMS.

*The public half.* Receivers fetch it from the issuer URL, which is an `https://` address without a path or a trailing slash, on a hostname that you can keep. The Managed Agents server's own address is unsuitable, since the server doesn't serve the keys at the paths that receivers request. A static web host works. This command produces the files for it:

```bash
CMA_AGENT_IDENTITY__ISSUER=https://agents.example.com \
CMA_AGENT_IDENTITY__KEY_FILE=./agent-identity/signing-key.pem \
  ./cma-server export-issuer -out issuer-files
```

The public keys land in `issuer-files/.well-known/`. The host then serves `issuer-files` from the root of the issuer's hostname, with `application/json` as the content type.

Running these two sets of commands a second time can replace the key and publish another one, and receivers then reject your servers' tokens.